The `haiku` alias in Claude Code uses Sonnet while in plan mode. On the Anthropic API and Claude Platform on AWS, the `availableModels` allowlist setting may block the Sonnet version it would plan with. Plan mode then uses the newest Sonnet version that the list allows, provided the `haiku` alias itself is allowed. If no version qualifies, plan mode uses Haiku.